A developer runs a tutoring app that rewrites its system prompt mid-lesson to reflect the student's level. After the switch to Claude Sonnet 5.6, ongoing lessons fail with a "bound to a different conversation" 400 error. When a thinking block is sent back, the Claude API checks that nothing before it changed: the system prompt, tools and earlier messages. By default, an edit fails this prefix check.

Append-only conversations are the proper fix. Where an edit can't be avoided, the request needs the `thinking-binding-controls-2026-08-01` beta header plus this setting, kept until the conversation ends:

```json
{
  "model": "claude-sonnet-5-6",
  "max_tokens": 16000,
  "thinking": {
    "type": "adaptive",
    "block_binding": { "prefix_mismatch_behavior": "drop_block" }
  },
  "messages": [{ "role": "user", "content": "..." }]
}
```

The API then drops the thinking blocks that fail the check.